A materials lab runs two research agents on the Claude API, one on Claude Mythos 5.1 and one on Claude Fable 5.1. Both keep discussing papers with scientists while crystal simulations run. Procurement proposes a move to Claude Platform on AWS or Microsoft Foundry (hosted on Azure).

The agents depend on async tools on the Messages API, where a `tool_result` block with `status: "running"` holds a slow call open until its outcome is sent. Neither proposed platform lists any Claude Mythos model for async tools, so the Claude Mythos 5.1 agent would need another model on both.

The Claude Fable 5.1 agent fares differently. Claude Platform on AWS lists Claude Fable 5.2, 5.1 and 5. Microsoft Foundry (hosted on Azure) is the only platform whose async tools list has no Claude Fable model, so moving there would mean changing models for both agents.